`tool`, imported from `@anthropic-ai/claude-agent-sdk`, defines a custom tool in the TypeScript Agent SDK together with `z` from `zod`. The example creates a tool named `search` with one string parameter, `query`. Its handler returns a `content` array holding a text item, and its annotations mark it as read-only and as interacting with external entities.

```typescript
import { tool } from "@anthropic-ai/claude-agent-sdk";
import { z } from "zod";

const searchTool = tool(
  "search",
  "Search the web",
  { query: z.string() },
  async ({ query }) => ({ content: [{ type: "text", text: `Results for: ${query}` }] }),
  { annotations: { readOnlyHint: true, openWorldHint: true } }
);
```